To find out which classic OAuth scope goes with a given Zoom chat API, a developer can consult a Chat category that includes the families `chat`, `chat_channel`, `chat_contact` and `chat_event`, with associated APIs listed under every scope. That category belongs to the file `skills/oauth/references/classic-scopes.md`, whose content comes from developers.zoom.us/docs/integrations/oauth-scopes/. The file is part of the Zoom plugin for Claude, found in Anthropic's knowledge-work-plugins repository on GitHub.